# Interview practice: tool-using agents on Claude Opus 5.6

These questions suit a candidate who will maintain a Messages API agent that is leaving Claude Opus 4.5. Each has a model answer.

**"Your orchestrator writes a handoff note into a system message directly after tool results. What could go wrong?"**
Claude Opus 5.6 might ignore text in that position, whether it is a handoff note or a decision. I would begin the message with a line that introduces what follows.

**"The agent calls a tool that messages the user, and you return the tool result. What do you expect back?"**
Possibly no `text` block at all, because Claude Opus 5.6 already answered through the tool. My code confirms that the block exists before reading it.

**"The agent uses context editing, the beta feature that clears tool results. It used to save its findings just before a clear. Will it still?"**
I wouldn't assume so. Claude 5.5 and earlier models receive a warning ahead of the clear, and Claude Opus 5.6 receives none. I would verify that the agent stores what it needs in time, for instance with the memory tool. If it doesn't, the tools returning those results go in the `exclude_tools` option.

**"How much context does the agent have after the move, and what must you send to get it?"**
The window grows from 200k tokens on Claude Opus 4.5 or 4.1 to 1M tokens, and no beta header is involved.

**"A colleague extracts a URL from a tool call with hand-written string slicing. Is that safe?"**
No. Relative to Claude Opus 4.5 and 4.1, Claude Opus 5.6 might escape forward slashes or Unicode characters differently. The call's `input` (csharp, go: `Input`) belongs in a standard JSON parser.